Web fetch in the Claude Messages API responds to references, not to subjects. With `web_fetch` in `tools`, a supported model such as `claude-opus-5-6` retrieves content for a prompt like "Summarize this article: `<url>`", since that prompt identifies a single page. The same model answers "What are best practices for REST API design?" directly and makes no fetch, because general-knowledge and open-ended questions that reference no particular page fall outside what the tool is called for.